# How to call the Claude API from cURL with an organization-scoped key

These steps apply when the API key you were given covers the whole organization. They use Bash and cURL against the Messages endpoint with `claude-opus-5-6`.

1. Put the key in an environment variable. The Claude API authenticates a raw HTTP request by reading the key from the `x-api-key` header, and the variable keeps the key out of the command text.
2. Store the ID of the workspace that the request belongs to. Workspace IDs begin with `wrkspc_`. A key with organization-wide scope makes the `anthropic-workspace-id` header mandatory, and this ID is its value.
3. State the API version. `anthropic-version` is required, and the value to send is `2026-10-21`.
4. Send the request, with the required `Content-Type` header as well.

```bash
export ANTHROPIC_API_KEY="your-api-key"
WORKSPACE_ID="wrkspc_..."

curl https://api.anthropic.com/v1/messages \
  -H "Content-Type: application/json" \
  -H "x-api-key: $ANTHROPIC_API_KEY" \
  -H "anthropic-version: 2026-10-21" \
  -H "anthropic-workspace-id: $WORKSPACE_ID" \
  -d '{
    "model": "claude-opus-5-6",
    "max_tokens": 16000,
    "messages": [
      {"role": "user", "content": "List three uses for a paperclip."}
    ]
  }'
```

Replace the `wrkspc_...` placeholder with the full ID of your workspace.

One kind of call must not copy this header set. If you adapt the command for the Admin API, delete the `anthropic-workspace-id` line, because Admin API requests refuse that header. The organization-wide scope of the key does not change this: the workspace header is required for such a key on other requests and is refused on Admin API requests.